**Procurement wants every channel that sells Claude Fable 5.2. Can someone list them with IDs?**

| Platform | Model ID |
| --- | --- |
| Claude API (all customers) | `claude-fable-5-2` |
| Claude Platform on AWS | `claude-fable-5-2` |
| Amazon Bedrock | An inference profile ID, such as `global.anthropic.claude-fable-5-2` |
| Claude Models on Google Cloud (Anthropic managed) | `claude-fable-5-2` |
| Claude Models on Google Cloud (Google managed) | `claude-fable-5-2` |
| Claude in Microsoft Foundry | `claude-fable-5-2` |

Amazon Bedrock is the one exception to the shared ID, and it serves Claude Fable 5.2 on the `bedrock-runtime` endpoint only. Claude Platform on AWS is a separate entry from Amazon Bedrock and uses the plain ID.